**Deprecated-model warning in Claude Code**

The deprecated-model warning was added in Claude Code 2.1.183 (June 19, 2026). It appears when the requested model is deprecated or has been automatically updated to a newer model. In print mode, which is started with `-p`, the release put the warning on stderr. Its coverage also reached models that are set in agent frontmatter.